**Q: My plugin has separate build, validate and test scripts. Do I need one Claude Code slash command for each of them?**

No, a single command can run all three. Anthropic's plugin-dev plugin, in its command-development reference, describes a multi-script workflow: a command that orchestrates several plugin scripts and then asks for their outputs to be reviewed and reported. The reference recommends it for complex plugin workflows with multiple steps. Each script is run through the `!` bash execution syntax from `${CLAUDE_PLUGIN_ROOT}`, the variable for the plugin directory's absolute path, and the frontmatter sets `allowed-tools: Bash(*)`:

```markdown
---
description: Complete build and test workflow
allowed-tools: Bash(*)
---

Build: !`bash ${CLAUDE_PLUGIN_ROOT}/scripts/build.sh`
Validate: !`bash ${CLAUDE_PLUGIN_ROOT}/scripts/validate.sh`
Test: !`bash ${CLAUDE_PLUGIN_ROOT}/scripts/test.sh`

Review all outputs and report:
1. Build status
2. Validation results
3. Test results
4. Recommended next steps
```